**Getting the contents of claude.ai attachments and knowledge files in an export**

A person importing claude.ai history into Claude Desktop in third-party (3P) mode may notice that conversation attachments and project knowledge files were left behind, since personal member exports omit them. Just one kind of export carries those contents, and an ordinary member has no way to request it; that right belongs to a workspace owner. It is called an organization-level export.